# Code review: classifying Claude Code limit messages

A teammate submitted this Python helper for sorting saved Claude Code error text:

```python
def classify(msg: str) -> str:
    m = msg.lower()
    if m.startswith("fable 5 limit reached"):
        return "consent"
    if "spend limit" in m:
        return "usage-credits"
    if "request rejected (429)" in m and "<html" in m:
        return "proxy"
    if "temporarily limiting requests" in m:
        return "throttle-first-failure"
    return "other"
```

**Consent branch.** `Fable 5 limit reached` is the opening used before v2.1.257; it is now `Fable limit reached`. These unanswered usage-credits consent messages also name the session's model, so Fable 5.2 yields `continuing on Fable 5.2` or `Fable 5.2 now uses usage credits`. With Remote Control connected, the two "prompt to confirm went unanswered" messages can end with `Claude stopped here · send a message to be asked again, or switch models`.

**Spend branch.** It merges different limits. Lowercase `spend limit reached`, seen through a Claude apps gateway, is the gateway operator's cap and not the usage-credits limit. The branch also misses `your team's shared budget`, and misses organizations with usage-based billing, where the wording is `usage limit` (`You've hit your individual usage limit`). The other named limits are `your monthly spend limit`, `your individual spend limit`, `your org's monthly spend limit` and `your channel's monthly spend limit`.

**Proxy branch.** The whole markup of an HTML 429 page from a proxy, load balancer or gateway was printed before v2.1.281. Newer versions show the page's title after the `·` when it has one, such as `Too Many Requests`.

**Throttle branch.** The label is misleading. As of v2.1.199, `Server is temporarily limiting requests` appears only after automatic retries with backoff, for every authentication method. Failing on the first occurrence was the earlier behavior for claude.ai subscription sessions, while API key and Enterprise sign-ins already retried.